Hana opened a tea stall seven weeks ago. She takes payments in one system, tracks invoices in another, and wonders which records Claude would use to tell her what is selling, and whether seven weeks is enough to start.

In Anthropic's Small Business plugin, the content-strategy skill leaves the first choice to her. Claude fetches data from the authenticated connector she picks, meaning a linked QuickBooks, PayPal or Square account. The standard date range is the last 90 days, but when less than 90 days is available, Claude takes the full history, so Hana's seven weeks are used in full. From those records it extracts four things: the product or service name, the date sold, the revenue and the quantity. These feed the analysis behind her 30-day content brief.